**`--system "@./prompt.txt"` on `ant beta:agents`**

`--system` on `ant beta:agents` is a plain scalar flag, and the Anthropic CLI passes `@./prompt.txt` through it exactly as typed. `--content` on `ant beta:memory-stores:memories` does the same, since `@path` is not reliable on flags of this kind. To load the file, set the field in a stdin body. The remaining fields can stay as flags, because body and flags are merged:

```sh
ant beta:agents create --name "Researcher" --model '{id: claude-sonnet-5-6}' <<'YAML'
system: "@./prompts/researcher.txt"
YAML
```